**`CLAUDE_CODE_DISABLE_1M_CONTEXT=1`**

`CLAUDE_CODE_DISABLE_1M_CONTEXT=1` is a Claude Code environment variable setting that normally makes auto-compaction, the automatic compacting of a conversation at a threshold, hold sessions on 1M-context models to a 200K window. For each model that Claude Code recognizes as having a native 1M window, it enforces the 200K limit on its own. For a model ID it doesn't recognize, it compacts at the window it assumes. Other configuration can defeat that enforcement, and Claude Code then warns that the 200K limit isn't enforced.